# Timeline: eight days of Claude Platform tooling changes

Between August 27 and September 3, 2026, several changes reached the keys, SDKs, and command-line tools that teams use around the Claude API.

**August 27, 2026**

The Claude Console began offering personal keys and service account keys, which act as a user or as a service account. They let organization admins track each account's usage more easily and ensure that key usage is legitimate. Existing workspace API keys were kept as a supported legacy option.

Six SDKs also shipped a rename: Python 1.2.0, TypeScript 0.122.0, Go 1.68.0, Java 2.59.0, Ruby 1.67.0, and C# 12.44.0. The beta Messages type for the container Skill reference changed from `BetaSkill` to `BetaContainerSkill`.

**September 1, 2026**

The `anthropic-version` header appeared in the guides for the Admin API's Claude Enterprise endpoints (user management and spend limits), the Claude Enterprise Analytics API, and the Compliance API. It belongs on every request to those endpoints, matching the rest of the Claude API.

**September 3, 2026**

Version 1.30.0 of the `ant` CLI added `ant apply`. A developer describes each agent, environment, skill, memory store, or deployment in a repository file, runs the command, and approves the printed plan to create or update it. The command writes a lockfile, `claude-lock.json`. Once it is committed, subsequent local or CI runs update the same resources and do not create new ones.

That day the per-message effort beta, which changes effort partway through a conversation, became available on Google Cloud for Claude Fable 5.1, Claude Mythos 5.1, and Claude Opus 5. The header, `mid-conversation-output-config-2026-07-01`, was the one already used on the Claude API.